A backend developer, Gareth, has a database helper agent whose file in `.claude/agents/` sets `permissionMode` and `mcpServers`. He copied it into his new Claude Code plugin, `my-plugin`, and noticed that the prefixed copy doesn't pick up those two settings. He is also halfway through deleting the original files as duplicates.

Claude Code plugin agents ignore four fields: `permissionMode`, `hooks`, `mcpServers` and `initialPrompt`. An agent file that sets any of them is not fully replaced by its plugin copy, so it should be kept in `.claude/agents/` after the migration.

Gareth goes through his agent files and keeps each one that sets any of the four fields, including the database helper. The other copied agent files can be deleted once the plugin loads without the `--plugin-dir` flag, unless he also works where a repository plugin doesn't load.